**Where do tab IDs come from in Claude's browser tool? I kept looking for a call that hands them out, and I wondered whether they have to look like `tab-1`.**

Your application assigns them. The Claude API's browser use tool (`browser_toolset_20260801`) lets Claude address tabs by `tab_id`, and any stable string works as the value, within the length and character limits of the `browser_state` block where you report open tabs. Your automation library's page identifier is fine, and so is a counter of your own, so `tab-1` is just one option.

The rule to watch concerns reuse: don't give a `tab_id` to another tab while a tab with that identifier is still listed as open in an earlier result. A counter that only increases avoids the problem.